**A teammate told me Claude Managed Agents only works on Anthropic's direct API. We're on AWS, so are we out of luck?**

Your teammate is mistaken. Claude Managed Agents, the service that runs the agent loop on managed infrastructure, is offered on four platforms, with beta status on each:

- Claude API
- Amazon Bedrock
- Claude Platform on AWS
- Claude Models on Google Cloud (Anthropic managed)

Two of those are AWS options, so check which one you use. On Amazon Bedrock, parts of the general guidance for migrating an existing agent to Managed Agents don't apply as written. Bedrock users should begin with the Bedrock-specific guide, Claude Managed Agents for Amazon Bedrock, before following the general migration steps.